A site reliability engineer wants a nightly job that collects a full Claude API usage report, and he refuses to deploy a `while True` loop that could run forever.

The Claude Cookbook's paging pattern for the `usage_report/messages` endpoint of Anthropic's Admin API has a built-in ceiling, `max_pages`. Its `fetch_all_usage_data` function defaults to 10, and its CSV export allows 20. The loop also ends when `data` is empty, `has_more` is false, `next_page` is missing or a request raises an error. A condensed Python version, where `headers` carries `anthropic-version` and an Admin API key in `x-api-key`:

```python
import requests

url = "https://api.anthropic.com/v1/organizations/usage_report/messages"

def fetch_all_usage_data(headers, params, max_pages=10):
    all_data, page_count, next_page = [], 0, None
    while page_count < max_pages:
        current_params = params.copy()
        if next_page:
            current_params["page"] = next_page
        try:
            r = requests.get(url, headers=headers, params=current_params, timeout=30)
            r.raise_for_status()
            response = r.json()
        except Exception as e:
            print(f"Error on page {page_count + 1}: {e}")
            break
        if not response or not response.get("data"):
            break
        all_data.extend(response["data"])
        page_count += 1
        if not response.get("has_more", False):
            break
        next_page = response.get("next_page")
        if not next_page:
            break
    return all_data
```